Webhooks at an electric scooter company sometimes fire twice. One of them triggers a job that gives Claude fleet tools in a city team's Slack channel, often while the team is mid-conversation with Claude. The developer worries about duplicate grants and about having to post a heads-up for those conversations.

The job attaches a Bundle, a named set of access for Claude, using the Claude Tag API, a beta for Claude Enterprise organizations only. Each attachment is a Bundle target. Attaching the same Bundle in the same place a second time returns the existing target, so the repeated webhook gets back the attachment that the first one made.

Running sessions are covered as well. After an attach request, Claude Tag tells the sessions running in that place that their access changed. This holds whether the target is a channel or a whole workspace.